**A teammate's code declares `"type": "computer_20251124"`, while the examples I've seen use `computer_toolset_20260801`. Is that a typo?**

It isn't. Claude's computer use tool, which gives Claude screenshot, mouse and keyboard control of a desktop, has two earlier versions that remain available in beta: `computer_20251124` and `computer_20250124`. Each one has its own beta header, and that header has to accompany every request:

- `computer_20251124` pairs with `computer-use-2025-11-24`.
- `computer_20250124` pairs with `computer-use-2025-01-24`.

The parameters for both are documented in the beta Messages API reference, so look there for their fields. Check your model before reusing the code, because each earlier version works only with certain models. Claude Opus 5.5 on the Claude API, for example, accepts only `computer_toolset_20260801` and returns a 400 error for the earlier versions.